K-2 students and multilingual learners receive a sentence starter or fill-in frame on each task that calls for composed sentences, while answers that are just a number, one word or a drawing go without. Copying a single bank of starters across all problems is ruled out. The help instead sits on the particular task with the hardest writing move, which can be the explain-why prompt next to a math equation. This placement of sentence supports is specified in the output contract of `k12-lesson-plan-creation`, a skill in the anthropics/k12-teacher-skills repository.